**Where should secrets live when a Claude Managed Agents session has to authenticate to outside services? I'd rather not build my own store for them.**

Put them in a vault. In Claude Managed Agents, which is in beta under the `managed-agents-2026-04-01` header, a vault is a resource that stores credentials Anthropic manages on your behalf. You create one with `POST /v1/vaults`, add each secret to it with `POST /v1/vaults/{vault_id}/credentials`, and then attach the vault to the session through `vault_ids`. In the Python and TypeScript SDKs, the first two steps are `client.beta.vaults.create` and `client.beta.vaults.credentials.create`. Vaults accept MCP credentials, either OAuth with auto-refresh or static bearer tokens, and also `environment_variable` credentials.